An impatient customer of a compiler-fuzzing service clicks "Get my Anthropic link" three times, opens the first link, closes the tab and opens it again. The developer watching the logs wonders whether to add code that guards against this.

Enrollment links on Claude Platform, which send an end customer to the Verification Portal to link their user profile, tolerate that behavior. A link can be opened more than once until it expires, about an hour after creation. Each call to create a link returns a fresh one, and creating a new link doesn't cancel the earlier ones, so all three links stay usable until their own `expires_at` times. That also means a new link can't serve as a way to revoke an old one. If a link has expired, the service simply creates another.